"On-call health" is the required weekly metric in the handoff message defined by the `handoff` skill of Anthropic's On-Call Kit. It reports incidents and pages compared with last week, split by business-hours and off-hours, along with false pages, the rubber-stamp fraction (diagnoses acted on with no recorded verification step), and whether the trend is up or down. The skill explains that this part is how the whole setup is measured over time, pointing to `eval/replay.md`, and tells Claude to "never omit it and never soften it."